At a logistics firm, the head of security wants oversight of every vulnerability-scanning project without asking each team lead for an invitation. He also wants only platform engineers to be able to start new ones. So far he has tracked all this in a spreadsheet of who set up what.

Claude Security, the codebase vulnerability scanner available in beta on Claude Enterprise plans, handles this through role-based access control (RBAC). Admins configure the capabilities in custom roles to decide which roles can create projects and which can view, triage, or manage all projects.

An admin could give the platform engineers' role the ability to create projects, let the security analysts' role triage all projects, and let the head of security's role manage all of them. Each member on a custom role also needs both the **Claude Security** and **Claude Code** capabilities.